**Auto mode plus Code Mode in Claude Code: `classifier_verdict` is missing from some of my Bash telemetry events. Bug?**

It's expected. Code Mode is the experimental feature in which Claude writes JavaScript to make tool calls, and in auto mode the classifier reviews each piece of code instead of each call. A call covered by that review has no `classifier_verdict` in its OpenTelemetry events.

To find the verdict, take the call's `request_id` and look up the `tool_decision` events of the `REPL` tool, the tool that runs the code, with the same `request_id`. One limit applies: when several such events match, nothing in the events tells you which piece of code made the call.